Dropping database tables that nobody had queried in 90+ days was the kind of basic cleanup an agent handled in August 2024, coordinating with people in Slack as it worked. Its builder, Dexter Horthy, explained: "We weren't comfortable with an AI application running raw SQL unsupervised, so we wired in some basic human approval steps." Demos to startups around San Francisco brought in the first paying customers. That agent was the MVP of HumanLayer.